A video editor named Aylin heard from a colleague that Claude can write invoices and look up receipts for German companies. Her own UG keeps its books in spreadsheets, and she asks whether she can simply switch the feature on tonight.

Her colleague was describing the Legistry connector in the Claude marketplace, and it has a prerequisite. The listing states: "Voraussetzung ist ein Konto bei Legistry mit mindestens einer Gesellschaft." In English, the user needs an account with Legistry, and that account must contain at least one company.

The connector works with the data that a GmbH or UG has in Legistry, a service for formation, bookkeeping and taxes of German corporations. So clicking "Add to Claude" on the listing is only part of what Aylin needs. She must also have a Legistry account with at least one company in it.